Students of a language-tutoring app complain that the tutor asks about their level and goals again at the start of every lesson. Rafael, the developer, has been pasting his own summary of earlier lessons into each new prompt.

Memory on Claude Platform addresses this. It is a client tool, which means Anthropic publishes the schema and trains Claude on it while the developer's code carries out the calls. With it, Claude reads and writes memory across sessions, so something noted in Monday's lesson can be read back on Thursday. Anthropic does not supply the storage: Rafael provides it. Four of the SDKs ship a helper that handles Claude's memory calls against that storage, so he should check whether the SDK he uses is one of them.